**Q: Could someone show me the overall shape of an MCPB manifest, and which schema version to point at?**

A: The example `manifest.json` in the build-mcpb skill (from Anthropic's mcp-server-dev plugin) uses manifest version 0.4 and begins like this:

```json
"$schema": "https://raw.githubusercontent.com/anthropics/mcpb/main/schemas/mcpb-manifest-v0.4.schema.json",
"manifest_version": "0.4",
"name": "local-files",
"version": "0.1.0",
"description": "Read, search, and watch files on the local filesystem.",
"author": { "name": "Your Name" },
```

After `name`, `version`, `description` and `author`, the example has three more top-level fields. The `server` object contains `type`, `entry_point` and `mcp_config`. The `user_config` block defines install-time settings, and `compatibility` gives a Claude Desktop version range and platforms. MCPB itself is the bundle format that packages a local MCP server with its runtime.